**Say I get everyone in the MCP Apps Working Group to agree on a spec change. Is it then a done deal?**

Not for a spec change. In the MCP Apps Working Group, which maintains the official Model Context Protocol extension for interactive user interfaces, the required authority depends on the kind of decision:

- **Technical design within scope:** WG consensus is the authority.
- **Additive spec change:** WG consensus comes first, then Core Maintainer approval.
- **Breaking or fundamental spec change:** WG consensus comes first, then Core Maintainer approval plus wider review.
- **Scope expansion:** Core Maintainer approval is required.

Agreement inside the group therefore settles in-scope design questions, while every change to the specification, even a purely additive one, still has to go to the Core Maintainers.